`warnings`, `errors` and `trace_stats` are adapter diagnostics in the hillclimb eval report tooling for Claude Platform. The adapter's `load()` returns them in memory so that `build-report.mjs` can print them to stderr, under `--check` only. `build-report` removes all three before it writes `state.json` or `report.html`, because they can carry absolute paths and filesystem error text.

```ts
{
  warnings?: string[],
  errors?:   string[],
  trace_stats?: object[],
}
```